**`settings.alternative_hosts`**

`alternative_hosts` is the meeting setting that the Zoom plugin's Meeting Automation guide uses to add co-hosts. The guide patches `/v2/meetings/{meetingId}` in the Zoom REST API, setting the field to a list of email addresses joined by semicolons and setting `alternative_hosts_email_notification` to `true`. It warns that co-hosts must be set before the meeting starts. The Zoom plugin is a partner-built plugin for Claude.

```javascript
async function addCoHosts(meetingId, emails) {
  // Co-hosts must be set before meeting starts
  await axios.patch(
    `https://api.zoom.us/v2/meetings/${meetingId}`,
    {
      settings: {
        alternative_hosts: emails.join(';'),
        alternative_hosts_email_notification: true
      }
    },
    { headers: { 'Authorization': `Bearer ${accessToken}` }}
  );
}
```